**Q: I'm new to the Common Room plugin. Does the weekly prep brief research every meeting on my calendar to the same level?**

No, the depth varies. The partner-built Common Room plugin, in Anthropic's knowledge-work-plugins repository on GitHub, includes a weekly-prep-brief skill, and its briefing guide tells Claude to calibrate research depth based on account type. There are three levels: Full, Standard and Minimal. Full depth applies to strategic accounts, active opportunities, renewals within 90 days and first meetings with brand new prospects. A routine call with a mid-market customer gets Standard depth, and a quick check-in with a small account gets Minimal depth. The table of depths is in `partner-built/common-room/skills/weekly-prep-brief/references/briefing-guide.md`.